A string placed where the Claude API expects an integer is enough to get a request rejected. The same happens when the body is not well-formed JSON, when `messages` is present but holds no entries, or when one of the required parameters (`model`, `max_tokens`, `messages`) is absent. Each of these mistakes produces HTTP status 400 with the error type `invalid_request_error`, which calls for a fix to the request and not a retry.